A system message paired with a beta header is the shape of a Claude API request that sets effort, the cost-versus-quality level, per message. Placement is constrained, since the message must go in a particular position, and support depends on the platform and the model. This feature is per-message effort. Its placement rule, errors, restrictions, the moment a change takes effect and the time it holds are given at `https://platform.claude.com/docs/en/build-with-claude/effort-per-message.md`.